**What a gateway token names, and what follows from it**

Every token that a self-hosted Claude Managed Agents server presents to a model gateway names someone: a person, an organization, or the server. Two configuration choices depend on who that is.

The first is the credential supplier, set in `inference.credentials.supplier`. For a gateway that doesn't take one long-lived key, the block written for such a key is replaced by one of two others. The `azure` block suits a gateway that verifies Microsoft Entra ID tokens against its own app registration. The `oauth_exchange` block suits a gateway that takes short-lived tokens.

An `azure` token names the server's own Azure identity and no person. If the gateway must tell one person from another, `azure` cannot provide that, and `oauth_exchange` is required. With `oauth_exchange`, the server calls an HTTP callback that you build and includes the `principal`, the caller that created the session, so the callback knows whom the request is for.

The second choice belongs to that callback. Its reply carries a `reuse` field next to the signed assertion, and the field controls which sessions may use the resulting token. For a token naming one user, the default fits, because it confines the token to the session in the request:

```json
{ "assertion": "<signed JWT>", "reuse": "session" }
```

The alternative lets sessions share a token:

```json
{ "assertion": "<signed JWT>", "reuse": "deployment" }
```

A callback should send `deployment` only when the token names your organization and no individual.